**What a Claude API Cost-Optimization Pass Hands Back**

The `/claude-api cost-optimize` workflow reduces spend on the Claude API, measured as cost per completed task. It works through "levers", which are individual ways to lower cost, such as prompt caching or a lower `effort` setting. The pass closes with two deliverables: the cost profile and plan, and the changes.

The first deliverable is a record of reasoning. It states the assumptions fixed at the outset, namely the scope, the quality bar and the baseline. The token profile follows, and then the levers that were chosen, each paired with the measured expectation behind it. The plan also lists the levers that were deliberately passed over, with a reason for each, including those dropped because the platform in use does not offer them. That list exists so that whoever picks up the project next does not reopen questions already settled.

The second deliverable is the set of edits. Each lever gets a diff of its own, because a cost or quality effect can be traced to its cause only when the changes are kept apart. The diffs are numbered in the order of application. Free wins, which lower the bill without lowering output quality, come first. Effort and budgets come next, and model choice is last.

Sometimes the second deliverable holds no diffs at all. Levers must clear a ranking floor to be worth proposing, and when none does, the deliverable reads "no changes recommended". The workflow counts this as a success, to be stated plainly, and treats it as preferable to inventing a lever so that the report has something to show.